**Q: I lead a small team, and half my morning goes to figuring out what's late, what's stuck and who has too much on their plate. Would the Astravue App help with that inside a Claude chat, or would I still be hopping between windows?**

Those jobs are on the list of what the Astravue App covers. According to its Claude marketplace listing, you can track overdue work, review blockers and dependencies, and get a live view of team workload without leaving the conversation. The same description includes routine upkeep: logging time and managing checklists and comments. The app works with your own Astravue permissions, so what comes into the Claude conversation is limited to what you can already see in Astravue.